Declan owns a small shop that will simply never have one of the systems the reference assistant supports. He does not want the model offering something his business cannot do, and asks his contractor to take it out cleanly.

In anthropics/commerce-agents, a system the business does not have at all is made absent by turning off an `enable_*` switch on the role's config. That removes the system's tools (`absent_tools()`) and its prompt lines on all three paths, namely the Messages API runtime, the Agent SDK toolset and the MCP server, and the executor refuses those tool names. The contractor also parks the skills that need the system under `skills/_staged/`. The prompt bytes are then fixed for that deployment. A system that is merely not wired yet is treated differently: its method fails and its tool stays registered.